An engineering lead comparing language models for a clinical product wonders which criteria a peer company used to make its pick. Elation Health, a primary care electronic health record (EHR) and billing platform, selected Claude after evaluating it against real primary care workflows and concrete performance targets for chart intelligence inside the EHR. Anthropic's customer story reports that the decision came down to three things: latency, reasoning quality and safety. It adds that Claude performed well at following complex instructions, which it describes as essential for supporting physician decision-making while analyzing large amounts of clinical data. The model that ended up exclusively powering Elation's Clinical Insights chart summary feature is Claude Haiku 4.5. The lead can borrow the approach of testing candidates on actual workflows with defined targets.